# Dictation in the Claude Mobile Apps

Dictation is a way of entering a prompt by voice. In Claude for iOS and Claude for Android, a person can say a request aloud rather than type it on the phone's keyboard, and the app converts the speech into written words.

## Who can use it

Every Claude user has access to dictation on mobile. It is included on the Free, Pro, Max, Ultra, Team, and Enterprise plans. One condition concerns language rather than plan: support for languages other than English is in beta.

## What the conversation looks like

Speech plays a part only on the way in. The dictated prompt shows up automatically as text in the chat window, and Claude's response also arrives in text format. Someone who dictates a question about a recipe, for instance, sees the question written out in the chat and then reads the answer.

## How it differs from voice mode

The mobile apps have a second speech feature, called voice mode, which is separate from dictation.

- **Dictation** changes how a prompt is entered. Speech becomes text, the user sends that written prompt, and the reply is written as well.
- **Voice mode** is a full spoken conversation. The user talks to Claude, Claude talks back, and it can use the tools that the user has connected.

A quick way to tell the two apart is to check how Claude answers: dictation leads to a reply that is read, and voice mode leads to a reply that is heard.